**Q: So Stripe picked Claude Code as its one standard AI coding assistant and dropped the rest?**

That isn't what happened. At the time of Anthropic's customer case study on Stripe, the developer infrastructure team had enabled six different AI coding assistants and had not picked a single winner. The team's reasoning was that different kinds of engineers gravitate toward different interaction models: infrastructure engineers prefer command-line tools, while product engineers want in-editor experiences. Forcing everyone into one tool would have left productivity on the table. Scott MacVicar, who runs the group, put it this way: "Things are rapidly evolving here. We're really just going broad and haven't started doing any consolidation."